Every item in the `requests` parameter of the create call on Claude's Message Batches API describes one Messages request to run asynchronously. An item has two parts. The `custom_id` names the request and has to be unique, and the `params` object carries the standard Messages API parameters, such as `model`, `max_tokens` and `messages`. One item looks like this:

```json
{
  "custom_id": "my-first-request",
  "params": {
    "model": "claude-opus-5-6",
    "max_tokens": 1024,
    "messages": [{"role": "user", "content": "Hello, world"}]
  }
}
```

After the list is submitted, processing happens asynchronously rather than with immediate responses.